**I'm running a product launch in Q4 and keep pasting the same background into every Claude chat. Is there a better setup?**

Yes. A product launch is a good fit for a Claude project, which is a self-contained workspace with its own chats, instructions and knowledge base of uploaded files. Create one for the Q4 launch and upload your product specs, your competitive analysis and your notes from messaging brainstorms. Every conversation you start inside that project has access to those files automatically. Whether you ask a quick question about positioning or request a full document draft, Claude works with the launch context already available, and you stop re-uploading the same material each time.